**Q: All I want is to send Claude a prompt from my code and get a reply. Do I have to create an agent session for that?**

No. Direct interaction with a model is the job of the Messages API, the part of the Claude API that sends messages to Claude for conversational exchanges. The endpoint is `POST /v1/messages` on `https://api.anthropic.com`. Its reference, at `https://platform.claude.com/docs/en/api/messages/create`, is the complete API specification for direct model interactions.

Agent sessions belong to Claude Managed Agents, whose Sessions API is in beta and runs stateful sessions in managed cloud sandboxes. If you later have a large volume of Messages requests that can run asynchronously, the Message Batches API (`POST /v1/messages/batches`) processes them with a 50 percent cost reduction.